Mateo, a release engineer, sees long build identifiers in command output and has made them clickable in the Claude Code footer. The links work, but the text on each badge is cut off.

This is how labels behave in `footerLinksRegexes`, the user or managed setting that renders footer badges from regex matches. When an entry has no `label`, the label defaults to the matched text, and every label is truncated to 28 display columns. Since `label` accepts `{name}` placeholders filled from named capture groups in `pattern`, Mateo can show only the short build number:

```json
{
  "footerLinksRegexes": [
    {
      "type": "regex",
      "pattern": "\\bnightly-integration-pipeline-(?<num>\\d+)\\b",
      "url": "https://ci.example.com/builds/{num}",
      "label": "build {num}"
    }
  ]
}
```

The 28-column limit still applies to his custom label, so he keeps it brief.